BEES, Brian Impact Foundation's Benevolence Enhancing Expert System built with Claude, surfaces information to reviewers in a custom web app. The app is designed to make it easy to review everything about a prospective fellowship candidate or applicant. Reviewers previously had to conduct laborious manual searches on each prospective fellow. In Anthropic's case study, project director Soomin Syd Kim said of the change: "This is really huge in terms of improving efficiency in resource allocation."